Sharing activity for member-owned plugins in Claude Enterprise is not filed under an event with a `claude_plugin_` prefix. When a share is given in claude.ai, the organization's Compliance API Activity Feed shows `role_assignment_granted`. When the share is later withdrawn in claude.ai, the feed shows `role_assignment_revoked`. A feed query meant to follow plugin sharing should include both event names.